`permissions.blockWritesOutsideWorkingDirectories` is a Claude Code setting that arrived in version 2.1.314 on October 30, 2026. It made three tools, Write, Edit and NotebookEdit, refuse any path that lies outside the session's working directories. The refusal was not tied to one permission mode: the release applied it in every permission mode, so changing modes does not lift the restriction on those three tools.

```
permissions.blockWritesOutsideWorkingDirectories
```